**What an API-only review of a channel misses**

Looking at a Slack channel solely through the Claude Tag API (beta, Claude Enterprise organizations only) leaves some configuration unseen, the plugin list among it, so claude.ai is the place to inspect it. Transcripts worth keeping need to be exported ahead of time, and the agent ID is how they name the channel. Both steps matter because of the operation they precede: removing the channel from Claude Tag, which deletes that hidden configuration as well and is irreversible.